After a mid-stream server-side model fallback, a streamed Claude Messages API response delivers its thinking-block report twice, the second time in the final `message_delta`. Streams without such a fallback deliver it once, at the opening, on the `message` object of `message_start`. A handler should therefore capture the report from `message_start` and not wait for the closing event. The report is the `input_transformations` array, which lists replayed thinking blocks that were dropped or failed the check and needs the beta header `thinking-binding-controls-2026-08-01`.